Two signals can suggest that your own bucket is working for Claude Platform's Enterprise Frontier Safeguards (EFS) beta, and each has a limit. Objects under `slab/`, inside `safeguards-data/` in your organization's folder, confirm delivery of Sealed Safety Data only; Transcripts and Safety Cases aren't covered by that evidence. The other signal may appear ahead of the first object and shouldn't be relied on: the bucket's **Active** status in the Claude Console.